A hardware store's till software turns spoken sales such as "one hammer at twelve dollars" into records. Its developer has asked Claude for typed data and got a reply without errors, but can't tell where the struct ended up and is about to decode the text again.

That second decode is unnecessary. With structured outputs in the Anthropic Rust SDK (beta, `schemars` feature enabled), `parse::<Order>()` has already deserialized the JSON, and the value sits in the reply's `parsed_output` field:

```rust
#[derive(serde::Deserialize, schemars::JsonSchema)]
struct Order {
    product: String,
    /// Unit price in dollars
    price: f64,
}

let reply = client.messages().parse::<Order>(params).await?;
let Order { product, price } = reply.parsed_output?;
println!("{product}: ${price}");
```

There are two question marks to notice: one after `.await` for the call, and one after `parsed_output` to unwrap the typed value. `parsed_output` is a field, so it takes no parentheses.